A student named Wei is testing a first MCP server, a small unit converter, and keeps rewriting its code because the terminal check ends with status `1`. The server may be fine. In the MCP Inspector CLI, exit code `1` means either that the command line was refused or that something unexpected broke.

The JSON error line on stderr tells the cases apart through its `code` field. A value of `usage` points at the command: a malformed or wrongly typed `--tool-arg`, invalid JSON, a missing, unknown or conflicting flag, or an unsupported URL scheme. A value of `error` is the unexpected breakage. A refusal that has a more specific name keeps it while still exiting `1`, such as `store_unavailable` for an unreadable secret store or `events_unsupported`.

Wei appends `2>&1 | tail -1 | jq .error` to the command and, on seeing `usage`, fixes the flags.